**Prompt injection across synchronous and async Claude tools**

Prompt injection can happen with any tool connected to Claude. Tickets, emails, build logs and fetched pages all carry text that the developer doesn't control, and an attacker able to influence that text may embed instructions meant to redirect Claude, which is called indirect prompt injection. Async tools on Claude Platform increase one form of the danger. Their results can appear much later in the conversation than their calls, which raises the chance that someone can make fake text look like a tool's result.